# How to enable Claude Security as an administrator

Claude Security, the beta feature in Claude.ai that scans codebases for vulnerabilities, needs a few things in place before anyone can create a Project (a group of repositories to scan). If your organization already uses Claude Code in the cloud, most of the setup is complete and these steps are largely confirmations.

1. **Confirm the plan and seats.** The organization needs an active Claude Enterprise account. Every person who uses Claude Security needs a seat that includes Claude Code.
2. **Check billing.** Scans are charged at direct token cost, and there is no additional platform fee. On a plan with Standard and Premium seats, turn on usage credits first. Cost grows with repository size and with how often repositories change, so choose spend limits that fit the usage you expect.
3. **Grant GitHub access.** Install the Claude GitHub App on the repositories you want scanned. It is the same app that Claude Code in the cloud uses, and on a GitHub organization an owner may need to approve it. Then turn on the GitHub connector in Organization settings > Connectors.
4. **Switch the feature on.** Go to claude.ai/admin-settings/claude-security in the admin console. Once it is enabled, you can give Claude Security its own separate spend limit.
5. **Set permissions.** Configure capabilities in custom roles to decide which RBAC roles can create Projects and who can view, triage, or manage all Projects.
6. **Optionally enable Claude Code in the cloud.** With it, users run suggested fixes in the cloud. Without it, they copy a prompt into their own Claude Code.

One step belongs to users: each person who uses Claude Security connects their own GitHub account to Claude.